Dana uses Claude Code on a Max plan for weekend projects and on a Team plan at her job. She wants to decide whether her personal sessions contribute to model training, and she is unsure which legal agreement covers which account.

As a consumer user, she can change her privacy settings at any time at claude.ai/settings/privacy. Control over data training preferences is one of Anthropic's privacy safeguards for Claude Code, alongside limited retention periods for sensitive information and restricted access to user session data. Anthropic's Privacy Center explains retention further.

Her two accounts fall under different terms. The Consumer Terms apply to Free, Pro, Max and Ultra users, so they govern her weekend account. The Commercial Terms of Service apply to Team, Enterprise and API users, which includes her work plan. The Privacy Policy is the other document to review for full details.